**Q: I need to send one of my end customers to the Verification Portal. Does the Claude API have a call that gives me a link for them?**

The Create Action URL endpoint does this. It is part of the Claude API's User Profiles, which register the end customers that your platform serves, and it creates a link that sends the profile's end customer to the Verification Portal:

```
POST /v1/user_profiles/{user_profile_id}/action_urls
```

Replace `{user_profile_id}` in the path with the ID of that customer's user profile. You get the ID when you register the customer through Create User Profile, `POST /v1/user_profiles`.